**Q: Doesn't an AI model keep learning about the world as things happen? I assumed it would know yesterday's news.**

No. Everything a generative AI model knows comes from its training data, and that knowledge is frozen at a fixed date called the knowledge cutoff. Claude Academy's AI Capabilities and Limitations course describes the cutoff as a hard stop: without tools, the model has no access to any information from after that date. The "without tools" condition matters. Web search, retrieval, and tool use can give a model information it was never trained on. If none of those is in play and you haven't supplied the material yourself, yesterday's news is out of the model's reach.